`clear_thinking_20251015`, the Claude API's beta context editing strategy for earlier thinking blocks, has a default `keep` of `{"type": "thinking_turns", "value": 1}`. A request that includes the strategy and omits `keep` receives that value on every model. This holds even where the per-model default keeps all prior thinking, as on Claude Opus 4.5 and later. The per-model default applies when the strategy is absent from the request.